**Q: I mentioned Claude in a Slack group message and got "Group DMs aren't supported yet. Try a channel or a 1:1 DM instead." So the feature doesn't exist?**

It exists. Claude Tag works in a group DM, a Slack direct message among several people, once Claude has been added to it. That reply is about your particular conversation: who is in the group DM, or how Slack shares it, keeps Claude from answering there.

Those are the two things to look at, the members of the group DM and the way Slack shares it. In the meantime, the message names two other places to ask. You can use a channel or a one-to-one DM with Claude.